**Q: I'm adding web search to my Claude app. Which capability flag should I check, and is that enough?**

Check `server_tools.web_search.supported` in the model's `capabilities` object from the Models API. The broader `server_tools.supported` won't answer your question, since it turns `true` when the model accepts web search, code execution or both. A model could satisfy it through code execution alone.

The specific flag has two limits. A `true` means at least one version of the web search tool is accepted, which may not include every version. Your organization's settings also apply: if an administrator has disabled web search, the request can fail on a supporting model.

Should you add web fetch later, `server_tools` won't help. It covers only web search and code execution.